**Q: A sandboxed command in Claude Code tried to reach a site I hadn't allowed, and it just failed immediately. Did network approval break?**

It didn't break. Claude Code 2.1.349 (December 16, 2026) changed how the sandbox's network prompt works. After that change, a command to a site you haven't allowed failed at once, and a card asked about the site after the turn ended. The card offered two shortcuts:

- `Ctrl+X O` allows the site for the current session.
- `Ctrl+X Y` allows the site always.

Once you allow the site, Claude retries. So wait for the turn to finish, then pick `Ctrl+X O` for a site you need only now or `Ctrl+X Y` for one you use regularly.